**`fallbacks` list: how each entry qualifies**

`fallbacks`, when given as a list in a Claude API request, names the models that can take over if the request is refused. An entry qualifies only when it is a permitted fallback model of the model that you originally requested. The permitted list of the entry before it plays no part in the check. Access counts too: a model that you can't access is treated as not permitted.